An observability engineer already collects Claude Code prompt text through OpenTelemetry. After upgrading the team to 2.1.193, she finds the model's answers in the logs too and wants to know why.

Claude Code 2.1.193 added the `claude_code.assistant_response` OpenTelemetry log event, which contains the model's response text. The text is redacted unless `OTEL_LOG_ASSISTANT_RESPONSES=1`. When that variable is unset, however, it follows `OTEL_LOG_USER_PROMPTS`. A deployment that already logs prompt content therefore starts receiving response content on upgrade.

To go back to logging prompts only, she sets:

```bash
OTEL_LOG_ASSISTANT_RESPONSES=0
```

A colleague who wants response text in the logs sets the variable explicitly:

```bash
OTEL_LOG_ASSISTANT_RESPONSES=1
```